**Q: I figured I'd register all our MCP servers on my Claude Managed Agents agent now and wire up the tools later. Any problem with that?**

Yes, unreferenced servers are rejected. When you call the beta Create Agent endpoint (POST `/v1/agents` with `managed-agents-2026-04-01` in the `anthropic-beta` header), each server listed in the optional `mcp_servers` array has to be referenced by an `mcp_toolset` entry in the request's `tools` array. Declare a server only together with the toolset that points to it.

Two more limits apply to `mcp_servers`, which lists the MCP servers that the agent connects to. The array holds 20 servers at most, so an agent can't take a larger catalog, and no two entries in it may share a name.